**Polishing a tool description in a live conversation**

Improving the wording of a tool description seems harmless, yet on a Claude model with preserved thinking, such as Claude Sonnet 5.6, one rephrased sentence is enough to invalidate the thinking a conversation already holds. The cause is position: tool definitions precede every thinking block, so an edit there sits ahead of all of them. Adding or deleting a definition has the same effect. Applications should send an identical `tools` array on each Claude API request, and the only exception is a deferred tool.